Some hooks in a Claude Code mod pass over the controls and drawings that other mods produce. A mod is a plugin whose code runs inside Claude Code, and a reviewer can spot such a hook by running `claude plugin validate` on the plugin's directory and reading the `hooks:` lines, which list the events the mod receives. The marker sits right after the hook it describes, as in `ui.render{component=Pane} (default matcher key: plugin)`. That note, `default matcher key: plugin`, identifies the skipping behavior.